# Troubleshooting gateway single sign-on in Claude Desktop on 3P

These entries apply when Claude Desktop on third-party (3P) signs users in to an LLM gateway through `inferenceGatewayOidc`, the deprecated but still working object that describes an external identity provider.

### The configuration from the bootstrap server isn't applied
`inferenceGatewayOidc` and `inferenceGatewayBaseUrl` require consent. A bootstrap-delivered value waits for the user's approval unless machine-scoped device management set the server's address; `trustBootstrapDelivery` overrides that default. Values from an MDM profile, the local configuration file or the Enterprise Admin Console apply without approval.

### The redirect URI doesn't match
With `redirectPort` unset, the app picks a free loopback port each time. Entra ID accepts any loopback port, so leave it unset there. A provider that demands an exact match, such as Okta, needs a fixed `redirectPort` and a registered `http://127.0.0.1:<port>/callback`. If the registered URI uses `localhost`, set `redirectHost` to `localhost` and register `http://localhost:<port>/callback`; otherwise don't choose `localhost`.

### The app rejects the callback because of its referrer
Find the rejected host in the app log. Add it to `additionalRedirectReferrerHosts`, a space-separated list of hostnames accepted besides the authorization URL's host.

### Users sign in again whenever the token expires
Check `scopes`. Unset, the browser sign-in asks for `openid profile email offline_access`. Custom scopes in ID-token mode don't receive `offline_access` automatically, so add it to the space-separated list.

### AD FS doesn't match the `resource` value
`resource` must equal one of the relying-party trust's identifiers. A value without a scheme is sent as `https://<value>`, which is why a plain name or GUID fails. Add an `https://…` or `urn:…` identifier to the trust and enter that one.